A finance-operations developer writes a Python report showing which agent sessions have a spending cap. It crashes with a missing-key error on some sessions, although it already handles null values.

The cause is how Claude Managed Agents on Amazon Bedrock reports the cap. In the session object returned by the beta Create Session endpoint (`POST /anthropic/v1/sessions`), `budget` is the session's enforced spend ceiling. It is null when no budget is set, and the field can also be absent altogether. An absent field means the same thing: no budget.

On a response parsed into a dictionary, one lookup covers both cases:

```python
budget = session.get("budget")
if budget is None:
    print("no budget")
else:
    print("spend ceiling enforced")
```